`*.example.com` and `example.com` are two separate entries in `allowed_hosts`, the host list of a Claude Managed Agents (beta) cloud environment with `limited` networking, and they match different things. The wildcard form matches all subdomains, such as `www.example.com`, and leaves out the root name. The bare form matches its exact hostname and nothing else. This Python SDK call lists both to cover the root and its subdomains:

```python
environment = client.beta.environments.create(
    name="site-reader",
    config={
        "type": "cloud",
        "networking": {
            "type": "limited",
            "allowed_hosts": ["example.com", "*.example.com"],
        },
    },
)
```